The owner of a CNC machine shop was told that the new toolpath-checking agent runs its commands on the shop's computer, and he'd like evidence he can read himself.

A one-file test settles it for a Claude Managed Agents (beta) self-hosted sandbox. Send the session this message:

```text
Write the output of "uname -a" to hello.txt in your working directory.
```

Then open the file on the host of the worker, the process that executes tool calls. For an `ant` worker on Linux started with `--workdir /workspace`:

```bash
cat /workspace/hello.txt
```

On macOS, started with `--workdir ~/workspace`:

```bash
cat ~/workspace/hello.txt
```

If the contents describe that host's kernel, the tool calls ran there. Teams on Claude Models on Google Cloud (Anthropic managed) write their own worker, so they look for `hello.txt` in that worker's working directory.